A backlog of requests for higher spend limits in a Claude Enterprise organization can be cleared by a job that runs on a schedule. The organization writes the policy. One option approves automatically whenever the member's current cap, the `amount`, falls under a threshold, and leaves bigger caps for a person to review. After the policy runs, the job resolves each request with an approval or a denial. Its input is the set of pending requests, which the Spend Limits API returns through the Python method `client.beta.organization.spend_limits.increase_requests.list`.

```python
import anthropic

client = anthropic.Anthropic()

pending = client.beta.organization.spend_limits.increase_requests.list(
    status=["pending"], limit=100
)
```